To let Claude reach Gong from Claude Tag channels, an admin completes a short sequence: choose **Add**, pick **Gong** from the services, enter the required values in the connect form, then press **Connect**, which saves the connector. All of this happens at claude.ai/admin-settings/claude-tag?access=connectors, the page reached through Organization settings > Claude Tag > Claude's connectors. A first credential for a service saved there goes live in all workspaces and channels immediately.